**We already run under Legacy ZDR and want the newer Claude models for an internal tool. Is there any process for keeping zero retention?**

There is an application for this. An organization that already has legacy zero data retention (Legacy ZDR) can apply for a data retention exemption, which lets it use supported Covered Models under Legacy ZDR for internal use. Covered Models are the Claude models that otherwise require 30-day retention: Claude Fable 5.2, 5.1 and 5, Claude Mythos 5.2, 5.1 and 5, and Claude Opus 5.6. The exemption applies to the supported ones among them. The application covers three platforms: the Claude API, Claude Platform on AWS, and Claude Models on Google Cloud (Anthropic managed).